Creating an issue, updating one, getting one and listing several are the four issue operations named in the tools that Claude can use in a DevRev workspace. They correspond to `create_issue`, `update_issue`, `get_issue` and `list_issues`. All four belong to the DevRev plugin, which is listed in the Claude marketplace on claude.com.